`client_secret_basic` and `client_secret_post` are the values of `inference.credentials.exchange.auth.type` for a client secret. A self-hosted Claude Managed Agents server with the `oauth_exchange` supplier uses this setting to authenticate to the OAuth token endpoint that issues model gateway tokens. Either value requires `inference.credentials.exchange.auth.secret_file`, the path of a file holding the secret. Setting `exchange.auth` also makes `inference.credentials.exchange.client_id`, the server's OAuth client ID, required.

```yaml
inference:
  credentials:
    exchange:
      client_id: <client ID>
      auth:
        type: client_secret_basic
        secret_file: /path/to/client-secret
```